`choices[].message.tool_calls` is the response field in which Anthropic's OpenAI SDK compatibility layer returns the tool calls that Claude makes. It is fully supported when an official OpenAI SDK calls the Claude API. The related request fields are supported too: an assistant message may include `tool_calls`, and a tool message may include `tool_call_id`. One limit applies to tool definitions, where `strict` under `tools[n].function` is ignored; strict schema validation requires structured outputs on the native Claude API.